Permitted fallback targets are the models that may be named as a fallback for a given model, where a fallback re-runs a declined request. Claude Fable 5.2 has its own set. When Messages API code migrates from Claude Opus 5.6 to Claude Fable 5.2 and names `claude-opus-5-5` as its fallback model, that name has to be replaced with one of Claude Fable 5.2's permitted fallback targets. This step comes in addition to changing the main model ID from `claude-opus-5-6` to `claude-fable-5-2`.